# A Conversation About Reviewing Plugin Content

*Two engineers at a Claude Enterprise organization plan how to review plugins with the Plugins API.*

**Mina:** I want to read what is really inside a plugin, beyond its description.

**Theo:** List its history with `GET /v1/organizations/plugins/{plugin_id}/versions` and pick a version. Then `GET /v1/organizations/plugins/{plugin_id}/versions/{version}/content` downloads that version's files. Without the `/content` suffix you are just looking the version up.

**Mina:** Suppose I find a problem and correct it.

**Theo:** You upload the correction as a new version with a `POST` to the same `/versions` path.

**Mina:** Plugin objects have a `content_scan` field with a `reason`. Can my filter match on it?

**Theo:** Match both spellings. With the beta header `anthropic-beta: ce-plugins-2026-09-01`, you see hyphens, such as `credential-exposure`. Otherwise you see `credential_exposure`. Certain SDK and `ant` CLI releases send that header for you, so moving to a release that omits it changes the strings.

**Mina:** A team also wants to connect a Git marketplace. Do we have to connect it before we can examine it?

**Theo:** No. There are two endpoints for checking marketplace content beforehand: `POST /v1/organizations/plugin_marketplaces/validate_repository` and `POST /v1/organizations/plugin_marketplaces/validate_archive`.

**Mina:** I would like to review the most heavily used plugins first.

**Theo:** That ranking has to come from the Analytics APIs, which report which plugins and skills members use and how often. The Plugins API carries no usage reporting. You will also see usage there for plugins Anthropic publishes, but the Plugins API does not inventory those.